**What fields does an `environment_variable` credential need?**

*I've only stored MCP OAuth credentials in Claude Managed Agents vaults. My agent's script reads `NOTION_API_KEY` from its environment. What's the JSON for that?*

Set `auth.type` to `environment_variable` and pass the credential to `client.beta.vaults.credentials.create(...)`:

```json
{
  "display_name": "Notion API key for sandbox",
  "auth": {
    "type": "environment_variable",
    "secret_name": "NOTION_API_KEY",
    "secret_value": "ntn_your-secret-here",
    "networking": {
      "type": "limited",
      "allowed_hosts": ["api.notion.com"]
    },
    "injection_location": { "header": true, "body": false }
  }
}
```

`display_name` sits at the top level, and everything else goes inside `auth`. The credential is keyed by `secret_name`, and `secret_value` holds the real key. `networking` names the hosts that may receive the secret, and the optional `injection_location` picks header, body or both. Your script sees only an opaque placeholder, which Anthropic replaces as the request leaves the sandbox. Self-hosted sandboxes don't support this credential type.